An orchestra no longer wants its tour-planning agent to use a venue-booking tool. The agent has been edited many times, and an early version listed a subagent that the current one has dropped.

The agent runs on self-hosted Claude Managed Agents and reaches the tool with a workload authorization grant (beta), so the server gets its OAuth access token. The first step in stopping that access is to remove the MCP server's entries and toolsets from the agent and from each subagent that any of its versions lists. The dropped subagent is therefore included.

New calls under the grant fail from then on, but a call that's already running can still finish. The `wag` credential and its vault stay in place. Refusal and revocation at the authorization server, a restart of the servers, and revoking other credentials for that MCP server still follow.